Dariela maintains a small payments library and runs a nightly automated review on a build box that is rebuilt from a clean image every morning. Each night the reviewer starts from zero and forgets what it flagged the day before.

The reviewer is `scheduled_review.py`, the companion script of the Claude Cookbook's scheduled repository reviewer recipe (Claude Agent SDK for Python, published August 26, 2026). It continues the previous review by resuming the earlier session, which works only if two local files survive between cycles:

- `.last_review_session`, which the script keeps beside itself in its service directory, the folder it runs from
- the session transcript that the SDK writes under `~/.claude/projects/`, or under the `projects/` directory in `CLAUDE_CONFIG_DIR` when that variable is set

Dariela's fix is to run the job on a persistent host where both files stay in place from one night to the next.